Plaintiff framing, also called offensive framing, is one way the chronology skill in the litigation-legal plugin (Anthropic's anthropics/claude-for-legal repository) assigns significance tags to timeline events. Under it, 🔴 marks events that establish elements of the claim (liability, causation, damages, notice), close gaps the defense will try to open, or start statute-of-limitations clocks in the plaintiff's favor. 🟡 marks events that support the claim but are subject to impeachment. ⚪ is reserved for background context.